The A1 Lane plugin, which the Claude marketplace lists for drafting, scheduling and publishing social posts and videos, is a bundle of several parts. One part is the A1 Lane MCP server, which the listing describes as hosted. Packaged with that server are workflow skills and slash commands.